**Summarizing old turns means a separate request and rebuilding `Messages` by hand, correct?**

*That's how I've been doing it in my Go service.*

On the beta tool runner in Anthropic's Go SDK, one method covers it. `CompactBeforeNextTurn` replaces the conversation history with a summary, and it takes an `anthropic.BetaCompactionConfigUnionParam{}`:

```go
runner.CompactBeforeNextTurn(anthropic.BetaCompactionConfigUnionParam{})
```

Include `anthropic.AnthropicBetaCompact2026_09_04` in `Betas` when you use it. Take care to pick that constant and not `anthropic.AnthropicBetaInlineTools2026_09_15`, which is the one for changing tools mid-run with `AddTools` and `RemoveTools`. The `runner` here is the value returned by `client.Beta.Messages.NewToolRunner`, which handles the tool use loop for Claude automatically.